**Q: I'm assuming that whatever the Legal Productivity Plugin says about a contract still has to go past one of our attorneys before we act on it. Correct?**

A: Yes. The Legal Productivity Plugin, published in Anthropic's anthropics/knowledge-work-plugins repository on GitHub, carries a disclaimer that says so directly: "This plugin assists with legal workflows but does not provide legal advice." The disclaimer then gives two instructions. Conclusions should always be verified with qualified legal professionals, and AI-generated analysis should be reviewed by licensed attorneys before it is relied upon for legal decisions. A contract review that the plugin produces is therefore input for your attorneys to check before a legal decision rests on it.